**How a member's Claude Code settings are chosen from RBAC Groups**

Suppose a Claude Enterprise organization has Claude Code managed settings on two RBAC Groups and a member belongs to both. The group that comes earlier in the precedence list `rbac_group_order` supplies that member's settings. Someone outside every listed group falls back to the default settings, and gets no settings when no default exists. This first-match behavior applies when the beta Claude API endpoint `GET /v1/organizations/claude_code/managed_settings/configuration` reports a `mode` whose `type` is `rbac_groups`.